Stopping an upload ahead of storage, and ahead of Claude seeing it, is possible through beta file checks in Inference hooks, available only to Claude Enterprise organizations with **Check files** on. The AI security server gets one request per covered upload at its existing endpoint, signed and headed like the other frames, and answers with a single verdict. **Test connection** won't exercise this path. The request omits `messages` and `model`, carries a `file` object, and is called a file frame, marked `"type": "file"`.